**Q: Why would deploying Claude Platform MCP tunnels with Helm need openssl? I thought `helm` and `kubectl` were enough.**

`openssl` (1.1.1 or later) comes into play when you install without programmatic access, the manual path. In that mode the chart's setup component isn't authenticating through Workload Identity Federation to provision credentials for you, so you do that work yourself:

1. Get the tunnel token from the Claude Console.
2. Generate a certificate authority (CA) and a server certificate.
3. Register the CA in the Console.
4. Supply the credentials to the cluster as Kubernetes Secrets.

You still use `helm` and `kubectl` for the deployment. If you would rather skip these steps, programmatic access is the recommended option. MCP tunnels are currently in research preview.